**`send_message` for helper reports**

`send_message` is a messaging tool that every agent receives in the Claude Cookbook recipe "Async multi-agent orchestration" (June 2026, Anthropic Python SDK). A spawned helper uses it to report to the lead, naming the lead in `recipient_ids` and putting the report in `content`. The result confirms delivery:

```
[helper1] send_message({'recipient_ids': ['lead'], 'content': 'done, slept 1s'}) → delivered to ['lead']
```

In the sample run, with `MODEL = "claude-opus-4-8"`, each of the three helpers made one `sleep` call, one `send_message` call and one `wait_for_message` call.